**Repeat refusals and unfinished work after a classifier stop**

A Claude Opus 5.6 conversation that still contains a refused request can return `stop_reason: "refusal"` again, and that remains possible until its context is reset. Sending the model a `user` message that explains the safety classifier stop doesn't remove the risk. That message, the refusal note, did cut down on the model disputing the refusal when Anthropic tested it. Its side effect was a higher chance that Claude Opus 5.6 left other parts of the stopped request incomplete.